Python SDK code that sends a `user.define_outcome` event, which sets a rubric-graded goal for a Claude Managed Agents session, contains no header handling. Calls under `client.beta.sessions.*`, such as `client.beta.sessions.create`, receive their beta header automatically from the SDK, and outcomes ask for nothing further. The header being set on those calls is `managed-agents-2026-04-01`.